**Paging through Admin API member and invite lists**

*I'm calling `GET /v1/organizations/users` for our Claude Enterprise organization over plain HTTP and only 20 people come back. How do I get the rest?*

Twenty is the default page size. Member and invite lists in the Admin API use ID-based pagination, controlled by `limit` (default 20, maximum 1,000) and at most one of `before_id` or `after_id`. Don't send both in one request.

Every response includes `first_id`, `last_id` and `has_more`. Use the two ID fields as the positions you page from, and continue requesting until `has_more` is `false`. `GET /v1/organizations/invites` works the same way. Group and custom-role lists follow another scheme, an opaque cursor, so this loop doesn't carry over to them.